**Q: What entity extraction scores should I compare against when I run the claude-cookbooks knowledge graph evaluation? Mine shift a little every time.**

The recorded baseline for entities in Anthropic's claude-cookbooks knowledge graph evaluation is 0.80–0.90 precision, 0.70–0.85 recall and 0.75–0.85 F1. Those ranges were recorded with `claude-haiku-4-5` and the extraction prompt from the guide.

Movement between runs is expected. The evaluation's README calls the ranges indicative, because actual scores vary from run to run due to model non-determinism. Check the model before comparing, too: the script now defaults to `claude-haiku-5-5`, and the README says to re-run it to refresh the ranges.